A restaurant chain's admin turns on **Plugin security scanning** in claude.ai and expects results for the forty menu-planning and scheduling packs that staff uploaded last year. No results appear for them, and she suspects the setting failed to save.

The packs are custom Agent Skills, and this outcome fits the feature's scope. The automated scanning that Claude Enterprise organizations can enable for claude.ai and Claude Cowork doesn't apply to Skills that were already in the organization when it was turned on. It applies to Skills that members upload or edit afterward.

A second exclusion concerns the whole organization. Scanning doesn't apply to organizations with certain data handling configurations, such as customer-managed encryption keys (CMEK), zero data retention (ZDR) or HIPAA readiness.

For the forty older Skills, the admin can use the manual review checklist, starting with `SKILL.md`, referenced markdown files and bundled scripts.